**Writing a recorder for Claude API traffic so I can diagnose preserved-thinking breaks. What should one output file look like?**

Use one `.jsonl` file per conversation, with one request body on each line. Include every request of that conversation, in the order it was sent, as the JSON that went over the wire.

Keep the assistant turns whole: their `thinking` blocks and `signature` values must be exactly as the API returned them. On preserved-thinking models such as Claude Mythos 5.1, the signature records the conversation that produced the block, and it is what the API checks on replay.

A file in this layout goes straight into the script that compares consecutive requests:

```text
python3 shared/preserved-thinking-migration/prefix_diff.py captures/conversation-0001.jsonl
```

These files contain unredacted user conversations, so never commit them.